**I've heard that what teachers put into Claude for Teachers isn't used to train Anthropic's models. True?**

Yes, that matches what Anthropic states: Claude for Teachers data is not used for model training purposes. Anthropic also says that student information is protected by its K-12 Data Processing Agreement. For schools and districts, Anthropic provides that agreement at the school or district level alongside the K-12 Terms. It gave these commitments in its August 28, 2026 announcement of Claude for Teachers for U.S. K-12 schools and districts.